The Claude TypeScript SDK's `betaRefusalFallbackMiddleware` handles refusal fallback on the client side and is registered on the SDK client. It stands in for `fallbacks`, the beta Claude API parameter that re-runs a declined request on another model at the server. Four platforms call for the middleware. On Amazon Bedrock, Vertex AI and Microsoft Foundry the server-side parameter is unavailable. On Claude Platform on AWS the situation differs slightly: Anthropic's docs don't list the parameter there, so the middleware is the option to use as well.